`approved_by_user`, the developer-written approval function in the simple Python streaming loop for Claude Managed Agents, is followed by a confirmation send and, on approval, by the tool itself. If an interrupt closes the custom tool call while the person is still deciding, the loop goes on to execute the tool anyway once the approval comes back. The async reference custom tool loop, which tracks each call's state from the session's own events, handles this case.

```python
approved = approved_by_user(event.name, event.input)
# ... send user.tool_confirmation ...
if approved:
    text = call_tool(event.name, event.input)  # runs even if an interrupt closed the call
```